**A coworker asked me to support a nonprofit I've never heard of. Can Claude help me learn what it does before I give?**

Yes, pre-donation research is one use of the Benevity connector, which gives Claude access to Benevity's database of verified nonprofits on paid plans (Pro, Max, Ultra, Team, or Enterprise). Once it is enabled, ask Claude:

```
Tell me about the mission and programs of [organization name]
```

Replace the bracketed text with the nonprofit's name. Profiles in the database include mission statements, program descriptions, and geographic focus. If you decide to give, do so on the nonprofit's website, since the connector is for research only and can't be used to donate through Claude.